**Our support chatbot built on Claude needs to give answers based on the same company information every time. Formatting isn't the issue; the content is. What technique fits?**

Use retrieval for contextual consistency. The idea is to ground Claude's responses in a fixed information set, meaning a defined body of material that the answers should rest on. It suits tasks that need consistent context, and chatbots and knowledge bases are typical cases. An IT help desk bot, for instance, can receive knowledge base entries on password resets and VPN setup in its prompt, along with an instruction to check those entries first. Showing sample output addresses the shape of a response, whereas retrieval addresses the information behind it, and a single prompt can use both.